# How to remove a service account from a workspace with the Claude API

The Claude API's Delete Service Account Workspace Member endpoint takes a service account out of a workspace. The call is `DELETE /v1/organizations/workspaces/{workspace_id}/service_accounts/{service_account_id}`.

## 1. Get the right credential

This endpoint needs an OAuth access token that carries the `org:admin` scope. An Admin API key will not work here. The token can come from either of two places: a workload identity federation (WIF) rule, or a login from the command line:

```bash
ant auth login --scope org:admin
```

## 2. Send the request

Set `WORKSPACE_ID` and `SERVICE_ACCOUNT_ID` to the workspace and the service account you want to separate, then run:

```bash
curl https://api.anthropic.com/v1/organizations/workspaces/$WORKSPACE_ID/service_accounts/$SERVICE_ACCOUNT_ID \
    -X DELETE \
    -H 'anthropic-version: 2026-10-21' \
    -H "Authorization: Bearer $ANTHROPIC_API_KEY"
```

The variable name `ANTHROPIC_API_KEY` can mislead. The value it holds for this call has to be the `org:admin`-scoped OAuth access token from step 1.

## 3. Read the response

A successful call returns HTTP 200 with three fields:

```json
{
  "service_account_id": "service_account_id",
  "type": "service_account_workspace_member_deleted",
  "workspace_id": "workspace_id"
}
```

The `type` field is `service_account_workspace_member_deleted`. The other two fields repeat what the request named: `service_account_id` is the tagged service account ID, which starts with `svac_`, and `workspace_id` is the tagged workspace ID, which starts with `wrkspc_`. If the target was the default workspace, the service account remains a member after the 200, because its implicit membership there survives the delete.